Typing "Claude by Anthropic" into the Play Store's search is how an Android user finds Anthropic's Claude app. The app's listing has an "Install" button, and clicking that button prompts the download. The app that arrives on the device is Claude for Android, which is supported on Android 8.0 Oreo and later versions.